**Twelve advisor models that encrypt their output**

Encrypted output is what twelve models return when they act as advisor, the model named in the definition of the Claude API's beta advisor tool. They are Claude Opus 5, 5.5 and 5.6; Claude Fable 5, 5.1 and 5.2; Claude Mythos 5, 5.1 and 5.2; Claude Sonnet 5.5 and 5.6; and Claude Haiku 5.5. With any of them, a successful `advisor_tool_result` block holds its payload in `encrypted_content`, next to a `stop_reason`. The `content` type that marks this shape is `advisor_redacted_result`.